**Q: I just cloned anthropics/financial-services. What's under `plugins/`, and what are the Microsoft 365 and scripts folders for?**

In the Claude for Financial Services repository, `plugins/` has three subdirectories. `agent-plugins/` holds one self-contained plugin per named agent. `vertical-plugins/` holds skill and command bundles by vertical, plus MCP (Model Context Protocol) connectors. `partner-built/` holds partner-authored plugins from LSEG and S&P Global.

Outside `plugins/`, the `claude-for-msft-365-install/` directory contains admin tooling to provision the Claude Microsoft 365 add-in. The `scripts/` directory has five files: `deploy-managed-agent.sh`, `check.py`, `validate.py`, `orchestrate.py` and `sync-agent-skills.py`.